**Reading a per-project server entry in `~/.claude.json`**

An entry like the one below, nested under a project path in `~/.claude.json`, defines an HTTP Model Context Protocol (MCP) server called `stripe` that Claude Code loads only in that project:

```json
{"projects": {"/path/to/your/project": {"mcpServers": {"stripe": {"type": "http", "url": "https://mcp.stripe.com"}}}}}
```

It is what Claude Code writes when you add a local-scoped server from inside `/path/to/your/project`. The command can leave the scope implicit or spell it out:

```bash
# scope left to the default
claude mcp add --transport http stripe https://mcp.stripe.com

# scope stated
claude mcp add --transport http stripe --scope local https://mcp.stripe.com
```